Podcast producers at a small network use two tools over their episode transcripts: a chat box that says which episode a quote came from, and an agent that drafts show notes. The chat box calls the Messages API and the agent runs on Managed Agents. The team is deciding where to host them and wants labelled transcript excerpts to work in both.

Search results, meaning `search_result` blocks that carry your text with a source and title, are available for all models through both APIs on three platforms:

- Claude API
- Claude Platform on AWS
- Claude Models on Google Cloud (Anthropic managed)

Usage differs between the tools. The Messages API takes the blocks in a tool result or directly in a user message. Managed Agents accepts them only in tool results, requires `citations` with `enabled` set to `true` on each block, and leaves citations out of `agent.message` events.